**Q: With the allowlist on, can someone still drag an extension file into Claude Desktop? And does it fully lock extensions down?**

Dragging no longer works. Once the desktop extension allowlist is enabled for a Team or Enterprise organization, users can't drag or click to install MCPBs (MCP Bundles, the `.mcpb` files that package desktop extensions). They can download extensions only from the sanctioned in-app registry, and they can't install any new desktop extension that isn't on the allowlist.

It is not a complete lock, though. The allowlist does not guard against individuals tampering with local MCP file contents after installation. It governs what gets installed and from where, but a person who alters an installed extension's local files isn't stopped by it.